The law-student `cold-start-interview` skill in Anthropic's claude-for-legal repository migrates an existing student profile from an old location. The condition is that a populated profile, meaning one with no `[PLACEHOLDER]` markers, exists at the old cache path but not at the config path:

```
old: ~/.claude/plugins/cache/claude-for-legal/law-student/*/CLAUDE.md
new: ~/.claude/plugins/config/claude-for-legal/law-student/CLAUDE.md
```

The skill then copies the file to the config path and tells the user what was migrated.